**`has_more` on `GET /v1/compliance/activities`**

`has_more` is the value that tells a client whether to keep paging through the Claude API's Compliance API endpoint `GET /v1/compliance/activities`. A page can hold fewer than `limit` activities while `has_more` is still `true`, so the number of activities on a page does not show whether the list has ended. The client should continue requesting pages until `has_more` is `false`.